**Q: Why would Anthropic's Entra wizard preselect v1? Our audience registration has `requestedAccessTokenVersion` set to 2, and now I wonder whether we picked wrong.**

Your registration is fine. In the Claude Console's **Connect workload** wizard, the **Microsoft Entra** tile's **Token issuer** selector defaults to v1 to serve tenants whose existing app registrations emit v1.0 tokens. Your Claude API audience registration issues v2.0 tokens, so switch the selector to **v2.0 (login.microsoftonline.com)**.

The choice matters because the registered `issuer_url` must match the token's `iss` claim exactly, and a v2.0 token carries `https://login.microsoftonline.com/<TENANT_ID>/v2.0`. To confirm which version your managed identity actually receives, decode a sample token and read its `ver` claim.